**The policy `tools` list on an in-process MCP server (TypeScript Agent SDK)**

The policy `tools` list lets a TypeScript Agent SDK app require approval for calls to a tool on an in-process MCP server, or deny them. It needs Agent SDK v0.3.301 or later and Claude Code v2.1.301 or later; an older Claude Code executable ignores it. Spread the object returned by `createSdkMcpServer()` under `mcpServers` and put the list beside it. The `tools` option of `createSdkMcpServer()` itself accepts tool definitions, not policy entries.

```typescript
// records is the value returned by createSdkMcpServer()
mcpServers: {
  records: {
    ...records,
    tools: [{ name: "delete_record", permission_policy: "always_ask" as const }]
  }
}
```